**Does the customer have a profile, and do they buy API access?**

These two answers decide how a platform on Claude Models on Google Cloud (Google managed) handles the user profile when onboarding to Enterprise Frontier Safeguards (EFS, beta). With a profile already in place, the platform only marks it as eligible. A buyer of API access gets a `passthrough` profile, shown here in Python:

```python
import anthropic

client = anthropic.Anthropic()

profile = client.beta.user_profiles.create(
    name="Example Co",
    access_type="passthrough",
    policy_attestations={
        "efs_edc_20261119": {
            "type": "list",
            "eligibility_list_id": "elst_011CZkZEw1jJdr7oATSiWoB2",
        },
    },
    workspace_id="wrkspc_01JwQvzr7rXLA5AGx3HKfFUJ",
    betas=["platform-efs-attestation-2026-11-05"],
)
```

The field is `access_type`; Java and PHP call it `accessType`, while C# and Go use `AccessType`.